**`sshHostProgramsPreinstalled` and app updates**

`sshHostProgramsPreinstalled` in Claude Desktop on 3P (third-party deployments) ties app updates to the state of SSH hosts. While the key is on, the app does not upload Claude's helper or Claude Code, and it takes them from the root-owned folder `/usr/libexec/claude-desktop-ssh` (Claude Code is the exception where a host's launcher locates it). Administrators should therefore hold app updates until the hosts have each release's programs in that folder. Devices that update first cannot connect.